Forward proxy images, meaning Claude Enterprise MCP tunnel stack images that you built with your forward proxy's certificate authority (CA), need rebuilding at three points: before each upgrade, before the forward proxy's CA changes, and after that CA changes. Each time, repeat only the five steps in "Add the forward proxy's CA to the images". Pinning the digests counts as part of those steps.